**Where should drop detection look: body or header?**

Code that needs to know whether the Claude API discarded earlier `thinking` blocks should parse the response body. A missing diagnosis header does not mean the history was accepted intact, because that header is unpublished and delivered only on a best-effort basis; a drop without it is still a drop. Header-only monitoring undercounts for exactly this reason. The body field to read is `input_transformations`, which requires the `thinking-binding-controls-2026-08-01` beta; without that beta the field is absent and drops are silent.